Twenty minutes is the time Claude offers for building two things from scratch when a user of Anthropic's ai-governance-legal plugin arrives with no documents at all. The first is the company's use case red lines, its automatic refusals, which the triage skill depends on to work correctly. The second is its vendor positions, which make it possible to review the next incoming agreement. These are described as the two things that matter most to nail down first, and the offer appears in the plugin's setup interview, the cold-start-interview skill in the claude-for-legal repository.